Oliver's walking-tour assistant reports no weather for Paris, although Paris is in his table. His logs show the model asking about "Paris, France" while his keys are bare city names.

Tools offered through the Claude API should tolerate variation in the arguments they receive. Claude Sonnet 5.5 (`claude-sonnet-5-5`) may pass "Paris, FR" instead of a bare city name, so the Claude Cookbook's mock `weather` tool, written in Python, normalizes it first:

```python
location = location.split(",")[0].strip()
```

The Cookbook's mock `news` tool lowercases the topic and matches loosely against its `news_data` categories, so "London tech" or "technology news" resolves to one:

```python
topic = topic.lower()
for key, headlines in news_data.items():
    if key in topic or (key == "technology" and "tech" in topic):
        return {"headlines": headlines}
```

Oliver adds the `split` line at the top of his function, and "Paris, France" becomes "Paris".